Two colleagues on a web team both use the Claude Code VS Code extension. One sees **12m** next to a small clock in the prompt box, and the other sees nothing and assumes her install is broken. The difference is the **New Look** setting, which decides where the prompt cache clock, an estimate of the time left before the prompt cache expires, shows its minutes.

With **New Look** off, the icon displays the minutes left during the countdown. With **New Look** on, the icon is hidden during the countdown, and she finds the minutes by hovering over the model name in the prompt box. If she changes the model, effort level, thinking, or fast mode with the setting on, the countdown keeps running, but the minutes don't appear again until the next response.